**Q: Is there a naming pattern for the accounting report tools in the retiring QuickBooks connector, and which ones exist?**

Yes. On "[Retiring] Intuit QuickBooks", a Claude connector that stops working in January 2027, the accounting tools share the prefix `qbo_accounting_`. Six are listed:

```
qbo_accounting_get_balance_sheet
qbo_accounting_get_ar_aging_summary
qbo_accounting_get_ar_aging_detail
qbo_accounting_get_sales_by_customer_summary
qbo_accounting_get_sales_by_product_summary
qbo_accounting_get_product_service_list
```

Every one follows the prefix with `get_` and uses underscores between words. A/R (accounts receivable) aging has both a summary tool and a detail tool, and the sales summaries come in a by-customer form and a by-product form.